A consultant is joining an agency and has been asked to move her personal Claude account into the agency's organization on Friday. Over the past year she built several reusable sets of instructions for proposals and client follow-ups, and she assumes they'll come along.

They won't. Those are custom skills, the skills you create yourself for specialized workflows, and they don't move when you migrate a personal Claude account to a Team or Enterprise organization. She needs to download any she wants to keep before she migrates.

In claude.ai she goes to her skills list. In the Claude desktop app the path is **Customize**, then **Skills**, or **Plugins** if the sidebar shows that. She opens each skill, opens the menu at the top of its page, and selects **Download**, which gives her a copy she can upload again.